**Retries for scheduled task runs in Claude Code on the web**

Scheduled task runs in Claude Code on the web were improved so that most runs hitting a temporary problem while starting were retried instead of failing. The Claude Code 2.1.345 notes (December 10, 2026) named three kinds of run: one-time runs, runs started with Run now, and runs triggered through the API.